**Q: A colleague told me that one of Caylent's Claude-powered migrations removed $600,000 a year in licensing costs. Is that accurate?**

Your colleague has it right, according to Anthropic's case study on Caylent. The customer was a global enterprise SaaS (software as a service) company. Caylent Accelerate, the agentic delivery system that Caylent built on the Claude Agent SDK, completed that company's database migration 58% faster, and the company also eliminated $600,000 in annual licensing. The amount is a yearly licensing figure for that one customer. Its 58% speedup is the low end of the 58% to 82% range that the case study reports across four engagements other than the flagship Arborgold migration.